**Session events in Claude Managed Agents**

Session events report changes to a Claude Managed Agents session as a whole. They include:

```
session.status_running
session.status_idle
session.status_rescheduled
session.status_terminated
session.deleted
session.updated
session.error
session.usage
session.thread_*
```

`session.status_idle` carries a `stop_reason`, with values such as `end_turn`, `requires_action` or `budget_reached`. `session.error` contains a typed `error` together with a `retry_status`. The `session.thread_*` events apply to multiagent sessions.